After fetching a channel, a developer at an animal shelter charity takes the `id` from the response, a value starting with `slch_`, and reuses it in the query string of the next call. The volunteer-coordination tool gets a `400` back.

The Claude Tag API (beta, Claude Enterprise organizations only) reads `slack_channel_id` and `slack_workspace_id` differently in a query parameter than in a body. In a query parameter they take Slack's own IDs:

| Query parameter | Slack ID starts with |
| --- | --- |
| `slack_channel_id` | `C` or `G` |
| `slack_workspace_id` | `T` for a workspace (Slack's team ID), `E` for an Enterprise Grid |

The `slch_` and `slws_` IDs are issued by the Claude Tag API itself. In a query parameter they start with the wrong letter, which is what triggers the `400`. The value the tool needs is already in the response under `slack`: `slack.channel_id` for the channel, `slack.workspace_id` for the workspace.